**Token count times price: the input cost formula**

The input cost estimate for a Claude API request is `input_tokens` multiplied by the model's price for a single input token. `client.messages.count_tokens(...)` in the Python SDK supplies the count before anything is sent. For `claude-opus-5-6`, $4 per 1M tokens works out to `0.000004` dollars per token. Other models need their own rate, and the result covers input only.

```python
count_response = client.messages.count_tokens(
    model="claude-opus-5-6",
    messages=messages,
    system=system
)
estimated_input_cost = count_response.input_tokens * 0.000004
print(f"Estimated input cost: ${estimated_input_cost:.4f}")
```